A general counsel at a manufacturing firm worries that an automated contract review might fill in a plausible price for an unpriced deal and then send it to a junior approver on the strength of that guess.

The vendor-agreement-review skill in Anthropic's commercial-legal plugin addresses this directly. Its instruction to Claude reads: "Do NOT silently assume a value and then use the assumed value to drive routing." The stated reason is that the assumption propagates into the approval call, which is a place the review shouldn't be guessing. When the main agreement gives no dollar value, Claude is told to stop and ask for it instead. The user can supply the Order Form value, state whether the deal is above or below the escalation threshold, or send the review to the higher approver.